**Incident review (example): a token-lifetime policy blocks Claude API access from AKS**

*System.* A Python service on Azure Kubernetes Service uses Entra Workload Identity. Its pod obtains a `client_credentials` token from Microsoft Entra ID, then exchanges it at `POST /v1/oauth/token` for an Anthropic access token through Workload Identity Federation.

*Symptom.* Exchanges that had worked began returning `401` with type `authentication_error` and the message `Authentication failed`. No code had been deployed.

*Investigation.* That response is opaque, so the engineer opened the Claude Console's authentication history page at `platform.claude.com/keys/workload-identity?tab=history` to read the deny reason. She then decoded the Entra token and went through the four most common Azure-side causes: issuer mismatch, token lifetime, audience mismatch and claim name mismatch. Issuer, audience and claim names agreed with the configuration. The difference between `exp` and `iat` was above 7,500 seconds.

*Cause.* An administrator had applied a tenant token-lifetime policy. The federation issuer, created by the **Connect workload** wizard, still had `max_jwt_lifetime_seconds` at `7500`, enough for the default 60- to 90-minute token but not for the extended one. Continuous Access Evaluation (CAE) can lengthen tokens in the same way.

*Fix.* On the **Issuers** tab of the Workload identity page, she raised `max_jwt_lifetime_seconds` to match the decoded lifetime. The trade-off was recorded: a longer accepted lifetime keeps a leaked Entra token exchangeable for longer.

*Verification.* The exchange was run again from inside a pod labeled for Entra Workload Identity. It met the success criteria: status `200`, an `access_token` beginning with `sk-ant-oat01-`, and an `expires_in` value in seconds.